**Running several tool calls at once from Claude's code**

Three budget lookups went out in parallel in the Claude Cookbook's November 24, 2025 expense example, which used Programmatic Tool Calling, the Claude API feature where Claude's code invokes tools in the code execution environment. Within `async def main()`, `claude-sonnet-4-6` collected one `get_custom_budget` call per employee ID in `exceeded_ids` and waited for all of the results in one statement:

```python
budget_tasks = [get_custom_budget({'user_id': emp_id}) for emp_id in exceeded_ids]
budget_results = await asyncio.gather(*budget_tasks)
```

The Python function that does the parallel waiting is `asyncio.gather`.